`GetMeetingShareController()` is the call on `meetingService`, the meeting service object of the Zoom Windows Meeting SDK, that returns the screen sharing controller as an `IMeetingShareController*`. The Zoom plugin's SDK guide in anthropics/knowledge-work-plugins uses it as the first of two lines that register a screen share listener. The second line hands a new `ShareEventListener`, a class implementing the share event interface `IMeetingShareCtrlEvent`, to `SetEvent`.

```cpp
IMeetingShareController* shareCtrl = meetingService->GetMeetingShareController();
shareCtrl->SetEvent(new ShareEventListener());
```